**Reviewing a teammate's cost-saving diff for our Claude API agent. Which kinds of edits need extra reading before I approve?**

Look for four kinds of change: a model switch, an edit to the conversation history, an edit to `system`, and an edit to `tools`. Any of them calls for reading Anthropic's Preserved thinking page, and the reading belongs before the diff is proposed, as soon as the idea makes the shortlist.

That page answers two questions: which Claude models run the preserved thinking check, and what a failed check does on each of those models. Look up the models that the agent uses, including the target of a switch. The page also governs which history edits are valid, and the client-side prune recipes in Anthropic's cost guide and cookbook don't account for it.